Phase 4 (Install) of Anthropic's On-Call Kit is where routines are pasted in order. In the kit's fictional web-shop example, the handoff routine (Mon 9am ET) came first. Next was alert-watch, pointed at `#payments-alerts` in shadow mode, meaning it posted to a separate review channel, `#oncall-claude-review`, for two weeks. The paging routine was held back until after shadow. Status reporting stayed on-demand, with anyone asking in the channel, which is the kit's default.